A team that wants Claude in Claude Tag to reach its monitoring tools has guided setup for three of them. The admin can follow a connection guide for PagerDuty, for Sentry or for Datadog, one guide per service. Since every member of a channel where the connector applies can use the monitoring service through Claude, the admin should connect an account dedicated to Claude and avoid using their own login.